Duplicating a shared Claude artifact is usually possible for people in your organization who can open it. The duplicate carries over the saved entries that person could see at the moment they made it. It also belongs to them: if you later stop sharing the original, they keep their copy. Saved entries are the information people enter into an artifact that remains the next time it is opened.